"Is 8400 dollars or something else?" asks a junior developer at a community theater's ticketing site. She is wiring a weekly spend email for the site's Claude-powered help desk, and she has summed the spending rows her script pulled without knowing the unit.

The Usage and Cost Analytics API endpoint `GET /v1/organizations/analytics/cost` reports amounts in cents. A summed `amount` of 8400 is therefore $84.00, and her email should divide by 100 before adding a dollar sign.

The unit carries into later arithmetic. Dividing those amounts by token counts from `GET /v1/organizations/analytics/usage` produces cents per token, so she needs to convert before comparing the result with a dollar figure. For a useful breakdown, she can request the endpoint with `group_by[]=model`, `group_by[]=cost_type` and `group_by[]=token_type`, then sum `amount` within each group.